**Q: I've used other rule engines before. How expressive is the JSON rule language in the Claude Cookbook content policy enforcement guide? Can I combine checks and match patterns?**

Both are possible. The smallest unit is a leaf assertion, which compares one field to a value in the shape `{"field": ..., "op": ..., "value": ...}`. The operators are `eq`, `neq`, `gt`, `gte`, `lt`, `lte`, `in`, `not_in`, `contains`, `not_contains`, `regex` and `exists`, so `regex` covers pattern matching. Conditions compose over those leaves with `all`, `any` and `not`. This condition from the guide's synthetic ad example requires two assertions to hold:

```json
{"all": [
  {"field": "state", "op": "eq", "value": "NJ"},
  {"field": "ad_category", "op": "eq", "value": "gambling"}
]}
```